Does the application meet the model's data retention requirement, and does its code edit earlier turns? Those are the first two questions to answer when Messages API code moves from Claude Opus 5.5 to Claude Opus 5.6. Prices don't change in this move. Existing thinking and tool choice settings from Claude Opus 5.5 also continue to apply on Claude Opus 5.6.